**Decision guide: how much to specify when asking the `pptx` skill for slides**

Anthropic's document skills are prebuilt packages that let Claude create Office-style files through the beta Messages API. The Claude Cookbook tutorial "Introduction to Claude Skills" (October 14, 2025) demonstrates two prompt styles with the Python SDK and `claude-sonnet-4-6` as its default model.

*Choose a one-line prompt when the details can be left to the skill.* "Create an executive summary presentation with 3 slides about Q3 results" is a complete request for PowerPoint. The Excel counterpart is "Create a quarterly sales report Excel file with revenue data and a chart".

*Choose a detailed prompt when you want more control.* The Anthropic-managed `pptx` skill works from a plain-language account of each slide: its title, its subtitle and the data for any chart.

*Choose a small deck when time matters.* The tutorial limits its example to 2 slides and 1 chart on purpose, to keep generation time low.

Either style uses the same request, where `client` is an `Anthropic` client:

```python
pptx_response = client.beta.messages.create(
    model="claude-sonnet-4-6",
    max_tokens=4096,
    container={"skills": [{"type": "anthropic", "skill_id": "pptx", "version": "latest"}]},
    tools=[{"type": "code_execution_20250825", "name": "code_execution"}],
    messages=[{"role": "user", "content": """Create a simple 2-slide PowerPoint presentation:
Slide 1: Title slide
- Title: "Q3 2025 Results"
- Subtitle: "Acme Corporation"
Slide 2: Revenue Overview
- Title: "Quarterly Revenue"
- Add a simple column chart showing:
  - Q1: $12M
  - Q2: $13M
  - Q3: $14M
Use clean, professional formatting.
"""}],
    betas=["code-execution-2025-08-25", "files-api-2025-04-14", "skills-2025-10-02"],
)
```

Moving between Excel and PowerPoint changes little. The `code_execution_20250825` tool and the three beta names match those of an Excel request, so besides the prompt the only edit is `skill_id`: `"pptx"` for slides and `"xlsx"` for spreadsheets.